`assist` is one of three pedagogy postures that a supervising professor can set for the draft skill in the legal-clinic plugin of Anthropic's claude-for-legal repository; the other two are `guide` and `teach`. A posture decides how the drafting work is split between Claude and the student. In `assist`, the skill tells Claude to produce the work product itself and to flag items for the student to review. The student edits the result and learns by reviewing.